`AsyncAPIClient`, as Claude corrected it in the Claude Cookbook "Memory & context management with Claude Sonnet 4.6" (published May 22, 2025), is a reusable async Python client. It keeps no shared mutable state, meaning no lists or counters on the instance that concurrent requests modify. For that reason its `fetch_all()` method can safely be called multiple times on the same object.

```python
client = AsyncAPIClient("https://jsonplaceholder.typicode.com")

first = await client.fetch_all(["posts/1", "posts/2"])
second = await client.fetch_all(["users/1", "users/2"])
```